**A colleague says our Claude API cache check passes as long as the first call shows `cache_creation_input_tokens` above zero. Is that the right signal?**

It is the wrong field and the wrong request. In a cache probe, the script that sends one representative request twice with identical bytes, the verdict comes from `cache_read_input_tokens` on the second request. A write on the first call does not show that anything was read back afterward. If the second request's `cache_read_input_tokens` is zero, the probe has failed and the script exits with a non-zero status. Keep printing `cache_creation_input_tokens` for both calls, along with `input_tokens`, `cache_read_input_tokens` and `output_tokens`, but tie the exit code to the second call's cache read alone.